**Procurement doesn't want another vendor account. Which clouds offer Claude so that we can stay with the one we already pay?**

There are four cloud offerings, and each lets a team keep the account and billing it already has:

- Amazon Bedrock
- Claude Platform on AWS
- Claude Models on Google Cloud
- Microsoft Foundry

AWS customers therefore have two routes. Amazon Bedrock is operated by AWS inside the AWS security boundary, while Claude Platform on AWS is operated by Anthropic and billed through AWS Marketplace. A company on Google Cloud would look at Claude Models on Google Cloud, which is billed through Google Cloud. A company on Azure would look at Microsoft Foundry, which has Azure-native endpoints and is billed through the Azure Marketplace.